**Muting suggestions in a channel with no Configure page**

In some Slack channels, a private suggestion from Claude Tag (a card visible only to you) offers no way to mute further suggestions. This happens where the channel lacks a Configure page, because suggestions there come without the **⋯** menu. The workaround is to use a suggestion in a different channel that does show the menu and select **Mute for a week** there. That 7-day mute reaches the menu-less channel too.